**Avoiding repeated builder code when sending session events in Rust (Managed Agents)**

Repeating the session ID and the builder chain at every send clutters an event loop for Claude Managed Agents (beta). Capture them once instead. With `events` set to `client.beta().sessions().events()`, define:

```rust
let send = |event: BetaManagedAgentsEventParams| events.send(EventSendParams::builder().session_id(&session.id).events([event]).build());
```

Afterwards a message, a tool confirmation or a custom tool result goes out as `send(event).await?`; remember the `.await?` on each call. Import `BetaManagedAgentsEventParams` and `EventSendParams` from the Rust SDK module `anthropic::types::beta::sessions::events`.